**Design note: tracking beta and GA status in our `ant` automation**

*Context.* Our automation wraps the Anthropic CLI (`ant`). We label every feature we call as generally available (GA) or beta, following what each CLI release reported, and we keep beta calls in a separate module.

*Recorded as GA*

- **Files API and Skills API.** Version 1.25.0 (2026-08-19) recorded both as GA, and also added the computer use and browser use toolsets.
- **Cache diagnostics.** Version 1.36.0 (2026-09-28) recorded the feature as GA, with `diagnostics` on Message and MessageCreateParams. That release added the `between_tools` thinking type as well.
- **Organization API endpoints.** CLI support started in 1.27.0 (2026-08-26), and 1.37.0 (2026-09-30) recorded the endpoints as GA.

*Marked beta when added*

- The `compaction` parameter and signed compaction blocks, from 1.33.0 (2026-09-15).
- Inline tool definitions and MCP (Model Context Protocol) tool-list pinning, supported from 1.35.0 (2026-09-22) in an entry marked beta.

*A case to handle with care.* The beta namespaces for files and skills changed after those APIs went GA. Version 1.28.0 (2026-08-27) switched them to the GA shapes and dropped their dated beta header pins. Any parsing we wrote against the earlier beta shapes must be rechecked before we cross 1.28.0.

*Labelled one by one.* The GA statement in 1.37.0 named the Organization API endpoints. That release separately added several things to the Admin API: Claude Enterprise analytics, spend limits, RBAC (role-based access control) groups and roles, per-user usage and cost reports, and Plugins and Plugin Marketplaces. It also allowed removing a plugin's org-wide installation setting. GA methods for analytics, spend limits and RBAC came in 2.5.0 (2026-11-02), and plugin support outside beta came in 2.20.0 (2026-12-14).